**Q: Quick check: Claude Code is basically a chat window in the browser, right?**

That is not how Anthropic describes it. The page for Anthropic's "Claude Code: Foundations" webinar calls Claude Code "the agentic coding tool that lives in your terminal and your repo." The description places the tool in the developer's terminal and code repository. The webinar's opening material matches that framing: attendees see how to install the CLI (the command-line interface), point Claude Code at a real repo, and run it on a live bug.